**One handler for every tool reply, and only some requests break**

*Our wrapper tacks a short reminder sentence onto each tool-result message. It has worked for ages, and it comes after the results, so ordering can't be the problem. Why does it fail now that we've enabled programmatic tool calling?*

Position doesn't matter here; the presence of text does. With programmatic tool calling on the Claude API, Claude's script in the code execution container (`code_execution_20260120` or later) calls your tools. While any of those calls is waiting for a result, your `user` message may hold `tool_result` blocks and nothing else. A text block is invalid before the results and after them.

The rule covers programmatic calls only. Replies to regular client-side tool calls can still carry text after the tool results, so drop the reminder only when programmatic calls are pending.